A user's question can reach Wolfram Alpha unchanged. The recorded output for the call below showed two content blocks, text followed by a tool request for `wolfram_alpha`, with the whole question copied verbatim into `search_query` and a stop reason of `tool_use`. That output is the first example in the Claude Cookbook's Python recipe on the Wolfram Alpha LLM API, published April 3, 2024, whose code sets the model to `claude-haiku-5-5`.

```python
print(chat_with_claude("What are the 5 largest countries in the world by population?"))
# Stop Reason: tool_use
# Tool Used: wolfram_alpha
```